`str_replace_based_edit_tool` is the tool name that goes with `text_editor_20250728`, a version of the Claude API text editor tool. Code that uses the text editor tool and migrates from Claude Haiku 3.5 or Claude Haiku 3 to Claude Haiku 5.5 should switch to this pair:

```text
Tool version: text_editor_20250728
Tool name:    str_replace_based_edit_tool
```

One difference matters during the switch: this version has no `undo_edit` command. Applications that don't use the text editor tool have nothing to change for this item.